**Q: Is there an API call for making a new Workspace in my Anthropic organization?**

Yes. The Claude API has a Create Workspace endpoint, `POST /v1/organizations/workspaces`, which adds a Workspace to your organization. You send the settings as a JSON body, and the response is a Workspace object describing what was created, including its `id`. The endpoint also accepts an `anthropic-version` header, which is an optional string. A short request with curl looks like this:

```bash
curl https://api.anthropic.com/v1/organizations/workspaces \
    -H 'Content-Type: application/json' \
    -H 'anthropic-version: 2026-10-21' \
    -H "Authorization: Bearer $ANTHROPIC_API_KEY" \
    -d '{
          "name": "Workspace Name"
        }'
```